**Two decisions to make before an agent runs**

How much may this run cost, and how will we halt it? Claude Managed Agents (beta) security guidance recommends answering both early: set the budget when you create each session, and plan the stop in advance. Spending is capped with session budgets and deployment budgets. A response in progress is halted with `user.interrupt`. Further events are blocked by archiving or deleting the session, new scheduled runs by pausing or archiving the deployment, and secrets are withdrawn by archiving or deleting the vault or credential that holds them.